# Worked Example: Reviewing a Zoom Video SDK for Linux Bot

Suppose a developer has written a bot for Zoom Video SDK 2.4.12 on Linux that captures video and audio and also injects audio. A reviewer compares it with the Linux guide in the Zoom plugin's video-sdk skill (`anthropics/knowledge-work-plugins`) and finds four problems.

**A missing delegate method.** The bot's `IZoomVideoSDKRawDataPipeDelegate` subclass implements `onRawDataFrameReceived(YUVRawDataI420* data)` and `onRawDataStatusChanged(RawDataStatus status)` only. Version 2.4.12 requires a third method, which may be empty:

```cpp
virtual void onShareCursorDataReceived(ZoomVideoSDKShareCursorData info) override {}
```

The reviewer also passes on the guide's warning that this interface may gain or lose methods between SDK versions.

**A frame used asynchronously without a reference.** The bot hands each `YUVRawDataI420` frame to a background thread. The guide's pattern is to check `data->CanAddRef()`, call `data->AddRef()`, do the background processing, and finish with `data->Release()`.

**No audio subscription.** The bot defines `onMixedAudioRawDataReceived(AudioRawData* data_)` but never subscribes. The fix belongs in `onSessionJoin` or `onUserAudioStatusChanged`:

```cpp
IZoomVideoSDKAudioHelper* audioHelper = video_sdk_obj->getAudioHelper();
audioHelper->subscribe();
```

**An unguarded audio sender.** The bot's `IZoomVideoSDKVirtualAudioMic` class implements `onMicStartSend()` and `onMicStopSend()`, and it stores the sender in `onMicInitialize(IZoomVideoSDKAudioSender* sender)`. It never clears or checks that pointer. The corrected version follows the guide:

```cpp
virtual void onMicUninitialized() override { audio_sender_ = nullptr; }

void SendAudio(char* data, unsigned int len, int sampleRate) {
    if (audio_sender_) {
        audio_sender_->Send(data, len, sampleRate);
    }
}
```